When a lab wants to pass an analysis between members, co-write the results, and work from common projects, skills, and plugins, the collaboration features of Claude Science in Claude cover those needs. If one type of sharing is unavailable to members of a Team or Enterprise organization, the person to ask is an Owner, since that role decides which sharing options are on.